Whether you write any credential-swapping code for a federated workload that calls the Claude Admin API depends on the client. A script built on curl must trade its JWT for a short-lived `org:admin` token and place the result in the `authorization: Bearer` header. A workload on the Claude SDK or the `ant` CLI needs no such code, because the client does the trade at its first request and again, from a freshly read identity token, ahead of expiry. This step is the Workload Identity Federation token exchange.